Two teams at a furniture maker share one Claude model: one translates assembly manuals in bulk, the other runs a showroom design helper. The organization's limit is 2,000,000 input tokens per minute. A manager resists capping the translation workspace at 1,500,000, fearing those tokens will sit locked away on days when nothing is being translated.

A Claude API workspace rate limit doesn't reserve anything. It is a ceiling on that workspace's usage, and whatever the workspace leaves unused remains open to the others.

| Translation workspace uses | Left for other workspaces |
| --- | --- |
| 1,500,000 (its limit) | 500,000 |
| 1,000,000 | 1,000,000 |
| 0 | 2,000,000 |

On an idle day the showroom helper can draw on the full 2,000,000, and translation at full speed still leaves 500,000. Per-workspace rate limit configuration is not available on Claude Platform on AWS.